**Daily brief: choosing, verifying and writing items**

The `agent.md` file of Anthropic's Daily brief quickstart gives the agent three instructions for turning Slack messages and GitHub pull requests into a brief. An item earns a line only if the user would act on it today. Every item is to be verified against its live source just before posting. The brief is then written inside the length cap, which the user sets in `preferences.md`, with one line reserved for gaps.